A freelance event planner named Tomás has two kinds of work on his plate. Some jobs need his judgment as they unfold, such as shaping a proposal for a demanding client. Others he would happily never watch, as long as they get done while he is out touring venues. He assumes he needs a separate tool for each kind.

Claude Cowork covers both. It lets a user delegate complete, multi-step work to Claude, and it supports two ways of working. In the first, the user works alongside Claude and provides input. In the second, the user lets tasks run on a schedule and turns to other priorities.

Tomás can sort his jobs by one question: does he want a say along the way? The client proposal belongs in the side-by-side mode, and the hands-off jobs belong on a schedule.